**Q: Before I run `seed.py` for the Archil EDGAR demo: how big, how long, and can I shrink it?**

The full load in this anthropics/claude-quickstarts demo is about 70 GB on the disk and takes an hour or two. `seed.py` uses one sandbox with an exclusive mount. Besides three quarterly SEC series, it loads EDGAR's two bulk indexes. `submissions.zip` holds every company's complete filing history, about a million JSON files and 5 GB. `companyfacts.zip` holds every XBRL financial fact, 20k files and 18 GB.

Setting `EDGAR_FROM=2021q1` cuts the quarterly series to five years, and re-runs only fetch missing quarters. You must also set `SEC_USER_AGENT` in `.env`, because the SEC requires a `User-Agent` naming you on every download.